**Choosing how to sign in to Claude Code, alone or as a team**

Someone working alone can get into Claude Code with a claude.ai account. When a whole team needs access, three routes are open. The team can use Claude for Teams or Claude for Enterprise, it can go through the Claude Console, or it can rely on a cloud provider such as Microsoft Foundry, Amazon Bedrock or Google Cloud's Agent Platform. All of these are supported ways to authenticate in Claude Code.